**Refactoring recipe: one `send()` function for every request (Python, Claude API)**

Server-side tools such as code execution can end a response with `stop_reason: "pause_turn"`, meaning the turn is unfinished. A resume block belongs directly after every request, ahead of any other `stop_reason` check. When a manual loop calls the API from several places, a single wrapper guarantees that order.

```python
state = {"container_id": None}

def request(messages):
    extra = {"container": state["container_id"]} if state["container_id"] else {}
    response = client.messages.create(
        model="claude-opus-5-6", max_tokens=16000, messages=messages, tools=tools, **extra
    )
    if getattr(response, "container", None):
        state["container_id"] = response.container.id
    return response

def send(messages):
    response = request(messages)
    for _ in range(5):
        if response.stop_reason != "pause_turn":
            break
        messages.append({"role": "assistant", "content": response.content})
        response = request(messages)
    if response.stop_reason == "pause_turn":
        raise RuntimeError("giving up: turn still paused after 5 resumes")
    return response
```

`send()` never returns a paused response, so callers can test for `tool_use` or `end_turn` straight away. The `range(5)` bound stops a turn that keeps pausing from looping forever, and the `RuntimeError` makes that outcome visible.

`request()` owns the container, the sandbox in which code execution runs. From the first response that has one, each request carries the most recent `container.id`. Without it, a resumed turn would get a new container and lose the files written before the pause. The assignment is conditional because later responses may lack a `container`, and the known ID must survive them. With Skills, build the value as `{"id": <id>, "skills": [...]}` in place of the bare ID.

Skip the inner resume block if your main loop already appends paused responses and resends the request. In that case, add only a cap on the number of resumes.